**`seen`, `closed`, `asked` and `approved`: in-memory state**

`seen`, `closed`, `asked` and `approved` hold the state of a Python loop for Claude Managed Agents sessions with async tools, where the agent works while calls run. All four live in memory, so a restart erases them. The pattern is therefore meant for one turn at a time, on a session that the same process created.

```python
seen: set[str] = set()      # event IDs already handled
closed: set[str] = set()    # calls that have a result
asked = {}                  # custom calls awaiting a confirmation echo
approved: set[str] = set()  # calls this client allowed
```